The payroll-prep skill in Anthropic's Small Business plugin flags paid time off (PTO) taken beyond the balance an employee has available. The balance used for that comparison is the payroll system's own figure. With Gusto it comes from `get_time_off_balances`, and with QuickBooks Payroll it comes from the policy balances. The skill's anomaly rules forbid replacing that figure with an estimate worked out from accrual rules.